A master's student knows that his busy advisor will skim his proof in two minutes, while a labmate will work through it closely. He wants one document that serves both.

The Presentation Pass Prompt in Anthropic's math-olympiad plugin, stored in `presentation_prompts.md` and used to rewrite verified proofs, states this same aim: a strong grad student could reconstruct every suppressed detail, and a professor could skim the step names alone and nod. Its method is to number steps and also name them, as in "**Step 3: Fourier inversion and translation invariance.**" The prompt calls the name "a promise to the reader about what this block accomplishes." Reductions are signposted explicitly with wording like "We are reduced to showing that…". In the plugin's LaTeX template, a step begins this way:

```latex
\textbf{Step 1: [Descriptive name — what this step accomplishes].}
```